**Sending files to the API: form-data instead of JSON**

Yuki, a backend developer at a travel agency, has a helper function that turns every outgoing request into JSON. To push updated itinerary-planning instructions to an existing skill, she starts pasting the file contents into a JSON string and wonders what the field should be called.

Create Skill Version, a beta method of the Claude API, defines its body as form-data. The request carries the header `Content-Type: multipart/form-data`, and the skill's files go in the `files[]` parameter, which is an array of files. Yuki skips her JSON helper and attaches the file with curl's `-F` option:

```bash
curl https://api.anthropic.com/v1/skills/$SKILL_ID/versions \
    -H 'Content-Type: multipart/form-data' \
    -H 'anthropic-version: 2026-10-21' \
    -H "Authorization: Bearer $ANTHROPIC_API_KEY" \
    -F 'files[]=@/path/to/file'
```

The uploaded files must share one top-level directory that has SKILL.md at its root.